**I've got a scoring function I like but nothing that runs my Claude app over inputs. Does the function get rewritten to fit a new eval setup?**

No. Wrap it and build only the missing part. An eval can arrive with any mix of three pieces: test cases (an informal spreadsheet counts), a grader or scoring function, and a harness or script that runs the app over inputs. Whatever exists gets used. An existing grader is wrapped, and an existing harness gets a thin adapter instead of a replacement. In your situation the runner is the new work, along with cases if you have none. Before writing any code, state which pieces are being reused and which are being added.